**Q: Tool definition format for the Claude API?**

Each tool is an object with three fields: a `name`, a `description` of what the tool does, and an `input_schema` that describes its arguments. The schema has `"type": "object"`, a `properties` map with one entry per argument, and a `required` list naming the mandatory arguments. Here is a weather tool written as a Python dictionary for the Anthropic Python SDK:

```python
{
    "name": "weather",
    "description": "Get current weather information for a location.",
    "input_schema": {
        "type": "object",
        "properties": {
            "location": {
                "type": "string",
                "description": "The location to get weather for.",
            }
        },
        "required": ["location"],
    },
}
```

Notice that a description appears twice: once for the tool as a whole and once for the `location` argument inside `properties`.